**Troubleshooting: Linked billing surprises for invoiced organizations**

These entries cover Linked billing apps in Claude Platform OAuth (beta), where customers link their organizations to your app and the app bills them. They assume invoiced billing: your organization receives invoices from Anthropic for API usage and doesn't purchase prepaid credits.

**A colleague can't link to our new app, and the app receives `access_denied`.**
Check the app's status on the OAuth apps page in the Claude Console. A new app starts in **Testing** even when your organization is invoiced. The approval page refuses anyone who isn't on that app's **Test users** list, and your app gets `access_denied` if they go back to it. Add the person to the list.

**A test user can't choose a spend cap above $50 USD.**
This is expected. The testing rules for caps apply to invoiced organizations too: a monthly cap is required, and $50 USD is the maximum until the app is live.

**We skip review, so is there still setup to finish before publishing?**
Yes. Client authentication must be set up first. A homepage and a proven domain aren't needed.

**We edited the live app and nothing asked us to confirm.**
For an invoiced organization, clicking **Save changes** saves the edit. The Console doesn't check domains or ask for confirmation afterward, and Anthropic doesn't review the change.

**The logo changed before anyone clicked Save changes.**
Uploading or removing a logo on the live app is itself a save, and it likewise triggers no check, confirmation, or review.